**Q: What exactly stays restricted when Anthropic Sandbox Runtime runs with `default: "allow"` on macOS?**

With the top-level `default` option set to `"allow"`, Anthropic Sandbox Runtime (`srt`) restricts only the network and the ways a command could get another program to use it. Those ways are Apple Events, Launch Services, launchd jobs, Mach services, mounts, signals, raw packets, Unix sockets and typing into the terminal. Everything else is allowed.

Two cases are exceptions. When `filesystem.default` is `"deny"`, the full sandbox is kept. A command wrapped with filesystem lists or credential env rules of its own keeps the default profile.